# Questions and Answers on Zoom Classic Scopes for Contacts, Devices and Webinars

These answers follow the classic OAuth scope reference in the partner-built Zoom plugin for Claude (anthropics/knowledge-work-plugins), where each scope is a named permission shown with its associated APIs.

**Which Contacts scopes cover Search company contacts?**
Both of them do. The scope `contact:read` views the current user's contacts, and `contact:read:admin` views all users' contacts. Neither lists any other API.

**Does `device:read:admin` list any API that changes a device?**
It does not, even though its description is "Manage device". Its five APIs are Get Zoom Phone Appliance settings by user ID, Get device detail, Get ZPA version info, Get ZDM group info and List devices.

**Where do device changes appear?**
They appear under `device:write:admin`, which views and manages devices. Its change APIs are Add new device, Change device, Delete device, Change device association, Assign a device to a group, Assign a device to a user or commonarea, Upgrade ZPA firmware or app, and Delete ZPA device by vendor and mac address.

**Do the two device scopes overlap?**
List devices and Get device detail are listed under both.

**Which narrow scope shows webinar data on the Dashboard?**
That is `dashboard_webinars:read:admin`, which views all users' webinar information. It lists List webinars, Get webinar details, Get webinar participants, Get webinar sharing/recording details and Get post webinar feedback. Three QoS (quality of service) APIs complete it: Get webinar participant QoS, List webinar participant QoS and List webinar participants QoS Summary.